`index` is the field that identifies which content block an event belongs to in the Claude API's raw Server-Sent Events stream. A content block is one part of a message, such as a piece of text. A text block opens with an empty `text` value in `content_block_start` and closes with a `content_block_stop` that bears the same index:

```
event: content_block_start
data: {"type":"content_block_start","index":0,"content_block":{"type":"text","text":""}}

event: content_block_stop
data: {"type":"content_block_stop","index":0}
```